A workbook showing #REF! or #VALUE!, or caught in a circular reference, can be debugged by asking Claude to find where the error originates and propose a fix. The tool for this is Claude for Excel, a conversational sidebar inside Microsoft Excel. It is also the choice for changing a model's assumptions without breaking formula relationships, for learning how calculations flow between tabs, for filling a template or starting a new spreadsheet with sound formula structure, and for quickly visualizing data with pivot tables or charts.